A field sales representative has six client visits next Tuesday and needs an order that will work on the road. She also wonders which prospects she could reach in twenty minutes from her lunch stop. Mapbox's listing for the Mapbox connector in the Claude marketplace covers this under the heading "Route plans that hold up." It says users can compare real drive times, plan multi-stop trips, and "see how far you can get in X minutes from anywhere," where X is whatever number of minutes the user chooses. She can ask Claude to compare drive times between the visits, lay them out as one multi-stop trip, and show the area within twenty minutes of the lunch spot, all from live Mapbox data.